**Claude Code printed a line saying an image "could not be processed and was removed". What went wrong?**

```text
API Error: an image in the conversation could not be processed and was removed.
```

The API refused one of the images in your conversation. An image over the API's size or dimension limits is one example of what triggers it. The dimension limits are 8000 pixels on the longest edge for a single image, and 3000 pixels when more than 20 images are in context.

Resize the image before pasting it again, or capture a tighter screenshot. Should the line repeat turn after turn, update Claude Code, since older versions could cause image errors to recur.